**Cheat sheet: where to start and how to move on Claude Fable 5.2, Opus 5.6 and Sonnet 5.6**

All three models below accept the five levels of the effort parameter (`low`, `medium`, `high`, `xhigh`, `max`), which governs Claude's token spending per response. Their starting points and paths differ.

| Model | Suited to | Start at | Moving down | Moving up |
| --- | --- | --- | --- | --- |
| Claude Fable 5.2 | Demanding reasoning and long-horizon agentic work | `high`, the default | `medium` or `low` where evals show quality holds | `xhigh` for the hardest long-running coding and agentic work, after measuring a gain |
| Claude Opus 5.6 | Long-running agentic coding and knowledge work | `medium`, the default, set explicitly | `low` where quality holds | A higher level where the quality gain is worth the cost |
| Claude Sonnet 5.6 | The best combination of speed and intelligence | `medium`, the default, set explicitly | `low` uses fewer tokens, but the model checks its work less | `high` and `xhigh` first, since `max` can use many more tokens for no gain |

Claude Mythos 5.2 follows the Claude Fable 5.2 recommendations. On Claude Fable 5.2, `high` already delivers most of the capability gain. On Claude Opus 5.6 and Claude Sonnet 5.6, test other levels on your own tasks once `medium` is in place.

Adaptive thinking is always on for Claude Fable 5.2 and Claude Opus 5.6, so effort is the main control over how much they think and what requests cost.

**Output limit for Claude Opus 5.6.** Thinking uses up part of `max_tokens` (Java and PHP: `maxTokens`; C# and Go: `MaxTokens`) even if its content isn't returned. Use 128,000 tokens, the model's maximum, for agentic coding. Begin at 64,000 for other work at `xhigh` or `max`. Stream the response at these sizes.